**What tends to break when moving between Rivet versions?**

The Zoom plugin, a partner-built Claude plugin in the anthropics/knowledge-work-plugins repository, names four compatibility risks in its Rivet versioning reference, which covers upgrades of the `@zoom/rivet` package.

The first is drift in module and auth behavior across versions. The second is changes to type aliases or to the signatures of endpoint wrappers. The third is differences in event payload shape for webhook types, and the fourth is changes in receiver behavior in Node runtime or Lambda environments.

These are listed as risks to check for during an upgrade. The reference does not tie them to specific version numbers.